# How to Set Up the litigation-legal Plugin

These steps cover the first run of the Litigation Counsel Plugin (`litigation-legal`) from Anthropic's anthropics/claude-for-legal repository on GitHub.

**1. Run the cold-start interview.**

```
/litigation-legal:cold-start-interview
```

The interview writes the house practice profile, which persists across every matter.

**2. Work through the profile's three pillars.**

- *Risk calibration:* appetite, materiality thresholds, reserve/disclosure triggers, settlement authority, insurance profile and the severity-likelihood matrix.
- *Landscape:* company, geographies, regulated status, dispute patterns, frequent adversaries, outside counsel bench and internal stakeholders.
- *House style:* board/audit committee memo format, reserve memo format, outside counsel directive style, privilege conventions and escalation norms.

**3. Accept or change the defaults.** Each step comes with a sensible default, such as a 3×3 severity-likelihood grid, and everything stays freeform-editable. For counsel with no written framework yet, the plugin's README says the interview is "the thing that forces the articulation."

**4. Note where the configuration lives.** It is stored at the path below and survives plugin updates.

```
~/.claude/plugins/config/claude-for-legal/litigation-legal/CLAUDE.md
```

**5. Decide whether to add the optional integrations.** Several features refer to Gmail and scheduled-tasks integrations. Both need MCP servers configured in your own environment, and neither server is bundled with the plugin. You can skip them: the plugin runs end-to-end without either one and writes its outputs to files that you send manually.

**6. Set a calendar reminder.** No automatic scheduling is shipped, so the README's advice is to create a recurring reminder to invoke the weekly commands.